The opening exchange of a wildfire-watch bulletin generator is short, but the final bulletin runs long. Its Go developer wants a small output limit at first and a larger one afterward, without building a second conversation.

The Go SDK's tool runner (beta), which executes tools for Claude and tracks the conversation, allows this directly. Assign to the public `Params` field between `NextMessage(ctx)` calls, and the new value takes effect on the next API request.

```go
for {
	message, err := runner.NextMessage(ctx)
	if err != nil {
		log.Fatal(err)
	}
	if message == nil {
		break // conversation complete
	}
	runner.Params.MaxTokens = 2048
}
```

Two checks matter in this loop. Inspect `err` after every call, and break when the message is `nil`, because that is how the runner reports a finished conversation. Changing `Params` does not discard anything: the Go runner still appends the assistant message and tool results.